"Review Session Changes" is a command that Claude Code 2.1.334 added to the VS Code extension. It opens the files Claude edited in a session in one diff tab. A count of changed lines, newly shown in the chat header, opens that same view. The release also added an "Open diff" link to edit and write permission cards in chats opened from the session list, although this link does not appear in the extension's new look.